To get an oncall task started in Slack, a person writes an ordinary request to @Claude in the channel, such as "@Claude where are we?" for an incident status update or "@Claude set up oncall" for setup. The skill that matches the wording then runs. No slash command is involved; the README of the claude-tag-oncall plugin says that in Slack there are none, and lists plain-language examples for each of its skills.